If you expected printed results from an `ant` CLI list command and got an interactive explorer instead, that is the default behavior for list commands run in a terminal. It applies, for example, when listing the events of a Claude Managed Agents session with `ant beta:sessions:events list`. To get past the explorer and see the output, override the default by passing `--format auto`.

```bash
ant beta:sessions:events list --session-id <session_id> --format auto
```